`scheduler.max_concurrent_turns`, which applies only with `store.backend: postgres`, determines more than the ordinary turn limit of a self-hosted Claude Managed Agents server. The server also keeps extra slots that only subagent turns can use. Their number is a quarter of the setting's value, and never fewer than `4`. At the default of `128`, one server can therefore run 128 turns plus 32 subagent turns. Workflow agents have a separate limit, equal in size to this setting.